The `/monday-brief` workflow in Claude for Small Business, which summarizes cash, sales, pipeline and overdue invoices on one page, can recur automatically. If it is set to "weekly" during setup, it runs at the same time every Monday. There is an option to push the brief to a standing dashboard via an artifact or website. An owner can also upload a spreadsheet, and Claude builds the brief and reports from whatever is shared.